**Reviewing a pull request for our Claude Managed Agents setup. The author passed `multiagent={"type": "multiagent_20261001"}` to `client.beta.agents.create()` and says workflows stay off since nobody asked for them. True?**

No, that agent has dynamic workflows turned on. On create, every member missing from a `multiagent_20261001` block takes its default: `workflows` and `subagents` come up enabled, and `advisor` comes up disabled. Dynamic workflows let the agent start background runs of many agents, each of which uses tokens, so ask the author to state the intent. The recommended form writes it out even though it matches the default (Python):

```python
multiagent={"type": "multiagent_20261001", "workflows": {"type": "enabled"}}
```

To keep them off, write `"workflows": {"type": "disabled"}`. Managed Agents is in beta, and Amazon Bedrock accepts only the older `coordinator` type.